To estimate daily usage of a crossword-hint app, a developer plans to count how often his own encryption key appears in AWS CloudTrail, assuming each request leaves one entry. That count would be wrong.

His workspace uses Enterprise Frontier Safeguards (beta) on Claude Platform on AWS with a customer-managed key, meaning a key he created in AWS KMS and registered with Anthropic. After the key takes effect, CloudTrail records `Encrypt` or `Decrypt` calls on it, though there isn't one per request.

The log does answer a different question, which is who uses the key. His key policy allows the AWS service principal `aws-external-anthropic.amazonaws.com`, and each call made from outside his team should show that name in `userIdentity.invokedBy`. Should another caller appear, he gets in touch with his Anthropic account team.